Anthropic's Model deprecations page defines lifecycle terms such as Deprecated and Retired, and the dates on it apply to Claude in Microsoft Foundry. There is one exception. Where Foundry has a date of its own for a particular model, that Foundry-specific date is given in Anthropic's Deprecation history.